**We've had pages go unanswered overnight, so I'm curious: where does Anthropic's On-Call Kit write down what happened after someone was paged?**

That history belongs in the Ladder field of the entry in `paging-log.md`, the log in anthropics/oncall-kit to which Claude appends every page or no-page decision. Ladder traces the escalation along one of two paths. When a human responds, it records the time of the page and the time of the acknowledgement (the ack), as in the template's sample `paged 02:14 → acked 02:19 by a human`. When no ack arrives by the deadline, shown in the sample as `no ack by {{02:29}}`, the field records a single escalation, written `escalated once to @{{group}}`, and then the terminal step taken.